Comparing Claude models for a project raises two real questions about pre-answer reasoning and one that needs no checking. Whether a model can reason before it replies is settled, because every model can, on every supported platform. The open questions are what the model does when a Messages API request says nothing about reasoning, and which values it will take when the request does say something. Both answers differ by model. The feature is thinking, and the request field whose default and accepted values vary is `thinking`.